A construction company's counsel is sure the subcontractor received notice of the defect, since that is how these projects always run, but no letter or email in the file shows it. He asks Claude to fill in the row anyway so the chart looks complete.

The `/claim-chart` skill in Anthropic's claude-for-legal `litigation-legal` plugin tells Claude not to extrapolate. If the evidence for an element isn't there, the cell is marked `needs-evidence` or `gap`, and it is never filled with a guess. The skill also bars closing a gap from web search, training data, or "how these cases usually go," and it does not fabricate cites.

On his civil chart, a `gap` cell is red and is listed on the `_gaps` sheet with what is still needed. Gap detection is the skill's priority output, answering "what are we missing to prove [claim]".